**Adding an undocumented argument and a header to a batch lookup**

*Experienced with the Anthropic TypeScript SDK. I know extras get dropped without warning on `DELETE` requests and on methods like `client.messages.batches.retrieve()`. What's the workaround, and is there one for headers too?*

Use request options, the object passed as the call's last argument. For calls that silently drop extra parameters, put the value under the `query` or `body` option:

```typescript
await client.messages.batches.retrieve(id, {}, { query: { baz: "value" } });
```

Headers have their own option, `headers`, which adds them to the request.

Be careful with the first two, because they overwrite. `query` replaces any query parameters that the method would send, so list those in it as well. `body` replaces the entire request body.